A bicycle maker's support assistant puts the same long service manual ahead of each customer question. The developer wants Claude Platform to reuse that repeated material, but assumes that this leaves a saved copy of the manual to clean up with a scheduled job.

Prompt caching in the Messages API (`/v1/messages`) is the fitting feature, and it needs no such job. The prompts and Claude's outputs are not stored. What exists is KV cache representations and cryptographic hashes, held in memory for the cache's time to live (TTL) and promptly deleted after it expires.

In the Messages API, prompt caching is eligible for HIPAA readiness and for zero data retention (ZDR), both Legacy ZDR and the beta Enterprise Frontier Safeguards (EFS) ZDR. The related cache diagnostics feature (`diagnostics`) has narrower eligibility: "Yes (qualified)" for ZDR and "No" for HIPAA.